Highly sensitive data, regulated environments, and especially high trust requirements still make organizations hesitate to bring certain workloads to frontier AI. The proposed response is "to keep raising the trust bar across security, privacy, governance, and customer control," with the aim of letting more organizations use frontier capabilities safely and confidently. Both the diagnosis and the response came from Salesforce's Meir Amiel, answering Anthropic's question about what he wanted to make possible next in an interview dated December 18, 2026.